**Looking up an MCP skill when you have only its URI**

A user, another skill, or a server's instructions can hand a Model Context Protocol (MCP) client a URI like `skill://code-review/SKILL.md`. To turn that URI into the skill's entry, the client sends the request below, defined by the Skills extension (`io.modelcontextprotocol/skills`). The method is called `skills/get`, and clients issue it only after seeing the server declare the extension.

```json
{"jsonrpc": "2.0", "id": 2, "method": "skills/get", "params": {"uri": "skill://code-review/SKILL.md"}}
```

This shape applies to protocol revision `2026-07-28` or later. The required `_meta` request metadata is left out to keep the sample short and has to be added before sending.